A translation agency's agent collects glossary terms from client websites. The developer wants to stop it from running scripts on pages and to write a log line around every browser action. She plans two separate wrapper layers for this.

The browser toolset in Claude Platform's Python and TypeScript SDKs (beta) already covers both goals. Her driver, the class that operates the browser, exposes actions called members. The `configs` constructor option turns individual members on or off, so it can disable `javascript_exec`. An override of `execute` adds code before and after member calls, which suits the logging.

The two mechanisms affect each other. Once `execute` is overridden, the SDK counts every member as implemented and offers Claude every member that's on by default. Her `configs` must therefore disable each member that the driver can't serve, in addition to `javascript_exec`.